**When an MCP server rejects a page request that used to work**

A client asks for a later page of a list, passing the same pagination value as before, and the server answers with an error. Keeping the other cached pages and skipping the failed one is not the recommended recovery. Under the Model Context Protocol (MCP) specification version 2026-07-28, the client SHOULD throw out all the pages it has cached and fetch the list again from the start. The situation is described as the `cursor`, the parameter that selects a page, having become invalid.